**Q: What does `ProcessEnvironmentWork` actually let someone do? It showed up in a policy I'm reviewing for Claude Platform on AWS.**

That AWS IAM action covers handling work for a Claude Managed Agents environment. It authorizes five routes:

- `GET /v1/environments/{id}/work/poll`
- `POST /v1/environments/{id}/work/{work_id}`
- `POST /v1/environments/{id}/work/{work_id}/ack`
- `POST /v1/environments/{id}/work/{work_id}/heartbeat`
- `POST /v1/environments/{id}/work/{work_id}/stop`

The first one surprises reviewers. Polling uses the HTTP GET method, but it is mapped to `ProcessEnvironmentWork`, so `GetEnvironment` does not permit it. A principal that polls for work needs `aws-external-anthropic:ProcessEnvironmentWork`. The AWS managed policy `AnthropicSelfHostedEnvironmentAccess` includes this action alongside `GetEnvironment`, `GetSession`, `UpdateSession`, `GetSkill` and `CallWithBearerToken`.